Crisis helplines, such as those offered through Claude's crisis support resources, sometimes have wait times when demand is high. A person who is waiting has three options with helplines. One is to stay on the line. Another is to try a different contact method, for instance chat instead of phone. The third is to contact an alternative helpline, and claude.findahelpline.com lists multiple options for most locations.